A freelance developer is sketching an agent for a client and gets stuck on one design question: when a person tells the agent that it got something wrong, where does that lesson go?

The self-improvement loops presented in the webinar "How Warp builds self improving agents on Claude" answer with skills. The webinar's page on claude.com describes the topic as "Using skills as the substrate for agents to capture, review, and learn from human feedback." A self-improvement loop here means that human feedback signals are captured and turned into skill updates. Skills are what Warp's agents rewrite after studying how a team corrects them, with the aim of doing better next time. The webinar is on demand and features Warp founder and CEO Zach Lloyd with Anthropic's Applied AI team.